Two product families sit outside Access Transparency, the Claude Platform feature that records Anthropic personnel viewing an organization's content. The first is Claude for Enterprise and Claude Apps, which here means claude.ai Enterprise seats, Claude for Work, Cowork and Claude in Chrome. The second is the Claude consumer products: the Free, Pro, Max and Ultra plans. Content in either family is not covered.